An all-deferred tool list, one where every tool has `defer_loading: true`, makes a Claude API request fail with a 400. The exception needs two things together: the `inline-tools-2026-09-15` beta header on the request and a `tool_addition` block somewhere in `messages`. Even then there is a cost, because the first tool defined by value causes one full cache miss. Keeping a single non-deferred tool in `tools` avoids both problems, and a tool search tool qualifies.